**Withdrawing a policy attestation from Ruby (beta)**

To withdraw an attestation on a beta user profile, write null as its value; otherwise each value is an object. These values live in `policy_attestations`. Because the beta user profiles resource stopped sending a beta value by default in Anthropic Ruby SDK 2.18.0 (2026-12-07), both reads and writes of that field depended on the caller passing `platform-efs-attestation-2026-11-05`. Listing, retrieving and downloading eligibility lists is the exception, since those methods attach that value on their own.